Four Zoom Contact Center APIs (List business hours, Get business hours, List closures and Get a closure set) appear under two classic OAuth scopes in the Zoom plugin's scopes reference in anthropics/knowledge-work-plugins. One is `contact_center_operating_hours:read:admin`. The other is the queue-viewing scope, which additionally takes in listing and getting queues, a queue's operating hours, inbox access queues, scheduled callbacks availability, and the lists of queue agents, supervisors, templates, dispositions and disposition sets. That scope is `contact_center_queue:read:admin`.